**Reading Claude's final answer in a one-call tool exchange**

"I've scheduled your 30-minute sync with Alice and Bob for Monday, March 30 at 10am." is the expected closing reply from `claude-opus-5-6` in Anthropic's single-turn calendar example. It comes after the application sends the tool's output in a `tool_result` block. The Anthropic Python SDK exposes it as a text block in `followup`, the response to that second Claude API request:

```python
answer = next(block for block in followup.content if block.type == "text").text
```

On this response, `stop_reason` has changed from `"tool_use"` to `"end_turn"`.